# Questions from an HR lead about adopting Claude

**How much setup is involved?**
A few minutes, done once. You connect the apps your team uses, create a project for the handbook and templates, and add HR skills through the Human Resources plugin. Connectors give Claude access to your tools, a project holds reusable files and instructions for the chats inside it, and a skill is a saved set of instructions for one task.

**Our policies are in SharePoint. Does that work?**
Yes. The Microsoft 365 connector suits a policy library in SharePoint or OneDrive. Teams that keep the handbook, addenda, and onboarding template in Drive use the Google Drive connector.

**What about people data?**
The Gusto connector provides headcount and people data for reports. BambooHR covers employee records, time off, and reports.

**What can I run as soon as the plugin is added?**
Type `/policy-lookup` in any chat to have a company policy found and explained in plain language. Type `/onboarding` to generate an onboarding checklist and a first-week plan for someone joining.

**What kinds of output should we expect?**
With access to your tools and files, Claude can create documents and decks on your own templates, including policy updates, leadership readouts, and onboarding plans. It can also write drafts that a manager finishes by editing or commenting, follow your policies, and keep recurring requests, such as a quarterly survey readout, as skills your team runs again.

**Does Claude make people decisions?**
No. It can assemble what a decision needs. Decisions about people remain with your team, and each result should be read and evaluated before anyone uses or shares it.